**Same preamble, different ticket every time**

A classifier sends the Claude API a long fixed set of labeled examples followed by one new ticket per request. Caching through to the end of that prompt means writing the ticket to cache at a premium, and those bytes are never read back. Automatic caching does exactly this, because its breakpoint falls after the unique tail. The breakpoint belongs where the common text stops, set with an explicit `cache_control` marker.

```json
"content": [
  {"type": "text", "text": "<labeled examples>", "cache_control": {"type": "ephemeral"}},
  {"type": "text", "text": "<new ticket>"}
]
```